A general contractor asks who his biggest clients are and notices that one property manager shows up twice near the top of the list. The growth-pulse skill in Anthropic's Small Business plugin documents this trap in QuickBooks. Whenever sub-customers or jobs exist, the QuickBooks sales-by-customer summary emits a parent summary row and a separate total row for the same customer. Both rows carry the same amount, and the report's own top-customer list contains both.

The fix the skill gives Claude is to filter out rows whose metadata type marks them as a total before ranking customers or computing concentration, which is how much revenue depends on the largest customers. Without that filter, one customer occupies two slots in the ranking and the concentration figure is inflated. This check applies even after QuickBooks has been chosen as the single revenue source.